**One hour, two hours, and the order of expiry**

About one hour is how long the state of a single-target file upload from Claude should last on an MCP server, and about two hours when the upload request listed several targets. The upload URLs must go dead first, so no target still works once that period ends. The value with this lifetime is `requestState`, which the server creates and Claude echoes on the second tool call in the experimental MCP extension `io.modelcontextprotocol/files`.